When a shell command prints some normal lines and then an error, Claude should see them in that same sequence in the `tool_result`. An application implementing the Claude API bash tool achieves this by merging the two output streams of its bash process, so that reading stdout yields both. In Python, the merge comes from giving `subprocess.Popen` the argument `stderr=subprocess.STDOUT` alongside `stdout=subprocess.PIPE`.